**Comparing an old and a new runtime on the same inputs**

When a system has been uplifted on the same stack, comparing it with the original takes two runtimes, old and new, sharing one driver and one set of flags. The original is built in a scratch copy, never within `legacy/$system` itself, and these runs must not overlap with the test suite. More generally, every newly invented input goes through the legacy code as well as the new code. Claude works this way in step 4 of the Code Modernization plugin's `modernize-verify` command.